**Q: I use Anthropic's Sandbox Runtime as a library on Windows. With the profile read grant on, it points npm and git at my config automatically, doesn't it?**

It doesn't. The sandboxed process has its own profile, so tools don't look in yours. In the Windows alpha, this call returns variables pointing each tool at your config, for files that exist:

```
windowsProfileReadEnv(getWindowsProfileReadStatus({ srtWin }), yourEnv)
```

They are `NPM_CONFIG_USERCONFIG`, `GIT_CONFIG_GLOBAL`, `PIP_CONFIG_FILE`, `MAVEN_ARGS`, `RUSTUP_HOME` and `CARGO_HOME`. `GIT_CONFIG_GLOBAL` is for git 2.32+, replaces both global files, and is left out when you set it yourself. The library sets none of them; you pass the ones you want with the command's environment.